**The `budget` attribute in `anthropic_beta_deployments`**

`budget`, on each item of the Anthropic Terraform provider's `anthropic_beta_deployments` data source, is a spend ceiling stamped onto each session created from a Claude Managed Agents deployment. It is absent when no budget is set. Inside it, `limit.max_list_cost` is the maximum list cost the session may accrue. List price is used regardless of any negotiated discount, so the cap fires at or before the actual charge.

```hcl
data "anthropic_beta_deployments" "all" {}

output "budgets" {
  value = data.anthropic_beta_deployments.all.items[*].budget
}
```